**Dropping a dictation while Claude is still responding**

Someone recording a spoken prompt in Claude Code while Claude is answering can abandon the recording and let the answer continue, because pressing `Esc` to cancel dictation leaves the response running. The other cancel key is equally limited in effect. The prompt is not cleared and the two-press exit sequence is not begun when `Ctrl+C` is the press that cancels a voice dictation.